**Decision guide: which Claude product handles each step after an earnings report**

Updating a financial model after earnings involves three Anthropic products, and the right one depends on the step you have reached.

**Choose Claude Cowork to gather and compare.** It pulls the earnings data and cross-references it against your model. A question about where the reported number landed relative to your forecast also belongs here.

**Choose Claude for Excel to change cells.** Edits happen with the workbook open. Scenario work goes here too: Claude for Excel can build best, base and worst cases around the range of an assumption such as gross margin, placing them in a new Scenarios tab of the workbook. Wait until you have signed off on the assumptions before asking for those cases.

**Choose Claude for PowerPoint to build the slide.** Open the deck there after the workbook changes are settled. Because the Excel conversation carries over, Claude is already aware of the cells you edited.

**Choose a skill when the job will recur.** Earnings arrive every quarter and the loop stays the same. A Claude Cowork conversation that works can be saved as a skill, which puts you one click in when the company next reports.

| Need | Where to go |
|---|---|
| Pull earnings data and check it against the model | Claude Cowork |
| Edit cells in the open workbook | Claude for Excel |
| Build best/base/worst scenarios after sign-off | Claude for Excel |
| Build the slide for the meeting | Claude for PowerPoint |
| Repeat the process next quarter | A skill saved from the Cowork conversation |